`review_expiry_days` (Terraform) and `ReviewExpiryDays` (CloudFormation) control retention in an Amazon S3 Case bucket for Enterprise Frontier Safeguards (beta). Set the one for your tool when you deploy the bucket's setup file to keep Safety Cases (Anthropic's requests to investigate messages), Safety Notices or responses beyond the 2,555-day default. The number also applies to old versions: a file of these kinds that expires, is replaced or is deleted remains as a noncurrent version for up to that many days.